Three tickets sit in Marcus's queue at a logistics platform, and he is unsure which ones justify pulling in another team. One is a bug that needs a developer, one comes from an account saying it will cancel, and one has been open past the promised resolution time.

All three fit the customer-escalation skill in Anthropic's customer-support plugin. Its description names four situations for using it: a bug needs engineering attention beyond normal support, multiple customers report the same issue, a customer is threatening to churn (stop being a customer), or an issue has sat unresolved past its SLA, the service level agreement on timing. For the cancelling account, Marcus can model his request on one of the skill's own examples:

```
/customer-escalation Customer threatening to churn over missing audit log feature
```